**Entity summarization**

Entity summarization is the stage of the Claude Cookbook knowledge graph guide that gives hub nodes, the entities appearing in many documents, a full profile. Before it runs, each node holds only the one-line description from whichever document mentioned the entity first. The step pools every mention, adds the node's graph neighborhood as context, and has `claude-sonnet-5-5` synthesize the profile through the Anthropic Python SDK. The resulting summaries are the node content shown in search results or passed to downstream question answering.